A client service associate prepares review materials for three senior advisors. Gathering each client's details and holdings takes most of his mornings, and the advisors want the work shortened without giving up their say over it.

A partner statement on Anthropic's Claude for Financial Advisors page covers this case for firms that use SS&C Black Diamond Wealth Solutions. According to the statement, connecting Claude with SS&C Black Diamond Wealth Solutions allows advisors to bring client and portfolio information into their workflows. The partner names two effects: preparation time is reduced, and the advisors remain in control.

The partner's reasoning is that "AI is most effective for advisors when it works with the data and systems they already use." For the associate's team, that means linking Claude to the system already holding the information.